Owen, a research software engineer, is about to hand Claude a task on a repository from his lab's own git server. His feature branch exists only on his laptop, and he wonders what to prepare.

He is starting a session in a Claude Code self-hosted environment (public beta on Team and Enterprise plans), where a runner in the lab's network clones the code. For a git host other than GitHub, he checks these first:

- The runner has git credentials that work without a prompt for `https://<host>/<owner>/<name>`, the address it clones.
- The runner can reach the git host over the network.
- The Anthropic git proxy is turned off, if the environment's runners use it.
- His current branch is pushed to the git host, because the runner clones that branch.

The `origin` remote must also fit the expected address form. Then he runs `claude -p` with `--environment`.